**Window titles and clipboard text in a computer toolset driver**

Window titles and clipboard text count as screen content in the Claude SDK computer toolset (beta, Python and TypeScript), and all screen content is untrusted. Your driver, the code that operates the desktop, shouldn't run it or hand it onward without checking it. The reason is that the screen steers Claude's next action. A web page or a notification can use that influence to try to get Claude typing into the wrong window, or to trigger an action with real effects. The SDK doesn't apply this precaution for you.